After a dependency upgrade, Owen's test suite fails with hundreds of errors. Claude describes the opening and closing parts of the log but seems blind to the middle, and when Owen tells it to open the saved log file, it has no path to open.

Claude Code's Bash tool treats failed commands differently from valid ones. For a failure, Claude gets up to roughly 10,000 characters inline. Past that, it receives a head-and-tail excerpt of that size and no file path to the full output. A long valid result, by contrast, comes with a saved file that Claude can read or search.

Outside cloud sessions, Owen can raise `BASH_MAX_OUTPUT_LENGTH` so the excerpt is drawn from more of the output, or ask Claude to run fewer tests at a time.